Only the data analytics group at a retail chain is supposed to pilot Claude Desktop through the company's LLM gateway. Gustavo, the IT lead, registered the Microsoft Entra application last week, and he has just noticed that a colleague from the warehouse team completed the Entra sign-in with no trouble.

That is the default behavior. With Claude Desktop gateway single sign-on, where users authenticate with their work accounts and the app sends a per-user token to the gateway, anyone in the Entra tenant can sign in to the registered application.

To choose who can sign in, Gustavo restricts the application to a set of users in Entra. Microsoft explains how in its guide to restricting an app to a set of users, at `https://learn.microsoft.com/entra/identity-platform/howto-restrict-your-app-to-a-set-of-users`. He follows it for the application he registered for Claude Desktop and selects the analytics staff.